A developer who builds tools for neighborhood shops wanted to see what a finished monthly financial summary for an owner ought to look like before drafting her own. Anthropic's Small Business plugin, in the GitHub repository anthropics/knowledge-work-plugins, has one. Its month-end-prep skill includes a worked example of a P&L (profit-and-loss) narrative at `reference/examples/pl-narrative.md`; the full path in the repository is `small-business/skills/month-end-prep/reference/examples/pl-narrative.md`.

The example is built around a sample business, Cascade Candle Co., a small direct-to-consumer candle maker that sells mainly through Shopify and occasionally at local markets. It covers March 2024 in three parts: a scenario with figures and drivers, the narrative written to the owner, and a list of what makes that narrative work. She can read the inputs and the finished summary side by side in one file.